`model_binding_mismatch` is the reason the Claude API reports, with the beta header on, when it drops thinking blocks that the current model cannot read. Around Claude Haiku 5.5 it arises on a move onto that model from an Opus 5-series model, Claude Sonnet 5.5, or a Fable or Mythos model, and on a move away to a model that doesn't read its blocks. The request returns 200 whether `prefix_mismatch_behavior` is `"error"` or `"drop_block"`. Reasoning is kept from Claude Haiku 4.5 to Claude Haiku 5.5, and from Claude Haiku 5.5 up to Claude Opus 5.5, Claude Sonnet 5.5, Claude Fable 5.2 or Claude Mythos 5.2.